`HUMAN_PROMPT` and `AI_PROMPT` cannot be imported from the `anthropic` package under version 1.x of the Python SDK. Both constants were removed, and the SDK offers no new name for either one. A find-and-replace that handles renamed identifiers therefore has nothing to substitute here, and each line that uses the constants breaks until it stops depending on them.

```python
# Works on 0.x, breaks on 1.x
from anthropic import HUMAN_PROMPT, AI_PROMPT
```